The `invites` and `users` endpoints of the Admin API hold three sensitive actions on the membership of a Claude Console organization. A sensitive action is a request that can change access, weaken protections or move data, and it should carry an access token with the `org:admin` scope.

```
POST   /v1/organizations/invites
POST   /v1/organizations/users/{user_id}
DELETE /v1/organizations/users/{user_id}
```

In order, these invite someone, change a member's role, and remove a member.